# Dependency evaluation: adopting the `anthropic` gem

**Purpose.** The `anthropic` gem is the Anthropic Ruby SDK, a library for reaching the Claude API from Ruby applications.

**Compatibility.** The minimum supported version is Ruby 3.2.0. An application on an older interpreter has to upgrade before adopting the gem.

**Installation.** `bundle add anthropic` has Bundler write the dependency into the application's `Gemfile`.

**Type support.** Comprehensive types and docstrings are included in three formats: YARD, RBS and RBI. Projects that use Sorbet get types from the gem itself.

**Networking.** The HTTP transport is `net/http` from the Ruby standard library. Connections are pooled by way of the `connection_pool` gem.

**Diagnosing network trouble.** A failed connection surfaces as `Anthropic::Errors::APIConnectionError`, and a timeout as its subclass `APITimeoutError`. Either one keeps the underlying exception in `cause`, so the reason for the failure stays available. A smoke test can print it:

```ruby
anthropic = Anthropic::Client.new

begin
  anthropic.messages.create(
    max_tokens: 1024,
    messages: [{role: "user", content: "Hello, Claude"}],
    model: Anthropic::Model::CLAUDE_OPUS_5_6
  )
  puts "reachable"
rescue Anthropic::Errors::APITimeoutError => e
  warn "timed out: #{e.cause.inspect}"
rescue Anthropic::Errors::APIConnectionError => e
  warn "could not connect: #{e.cause.inspect}"
end
```

The timeout clause comes first on purpose. Ruby tries `rescue` clauses from top to bottom, and because `APITimeoutError` is a kind of `APIConnectionError`, the broader clause would take timeouts if it were listed earlier.